Wonder, the Claude marketplace plugin for creating and editing designs on a canvas that Claude can read and write to, includes six tools for working with design elements. Two of the names begin with `get_element`, and the other four end in `_elements`. The complete element group in Wonder's tool list is:

```
find_elements
get_element_code
get_element_tree
duplicate_elements
rename_elements
delete_elements
```